**Reading inputs and returning results from a custom Python tool**

Inputs reach a custom tool in the Claude Agent SDK as one dict, so the code reads `args["category"]` and `args["amount"]` and has no separate named parameters. Output leaves as a dict whose `content` list holds a text block. The function itself is declared with `async def`. These three traits define a handler for the `@tool` decorator.

```python
import json
from claude_agent_sdk import tool

@tool("check_policy", "Look up the expense policy for a category...", {"category": str, "amount": float})
async def check_policy_claude(args):
    result = {"category": args["category"], "requires_receipt": args["amount"] > 25.0}
    return {"content": [{"type": "text", "text": json.dumps(result)}]}
```